A fresh thread is the next step after granting a GitHub repository in Claude Tag. Start the new thread in the channel and name the repository in its first message. Naming it matters because a session begins with no repositories checked out; Claude clones a granted repository when the request names it or when someone in the thread says which repository to add.